The engineering lead at a recruiting-software company is planning a sprint. The goal is to let business clients have their Claude requests handled without retention, and she needs to know what must exist first.

Offering zero data retention (ZDR) to end customers, the company's own clients, has three prerequisites:

1. **An organization for end-customer traffic.** The company also finds out whether its own usage needs a separate organization.
2. **User profile IDs on requests.** It creates user profiles, sends a user profile ID on requests for the end customers that it offers ZDR to, and then checks its traffic. On a cloud platform, it checks what to link first.
3. **An admin who can accept the terms,** and who knows how to open Anthropic's Verification Portal.

The work can overlap. The company can get the terms before the organization and the user profile IDs are finished.